**Q: My understanding is that the `budget-impact` command in the claude-cookbooks chief of staff agent has the main agent run the numbers itself, on a decision hardcoded in the file. Correct?**

No, on both counts. In this Claude Agent SDK example from anthropics/claude-cookbooks, the `budget-impact` slash command tells Claude to hand the analysis to a subagent, a separate agent that takes on delegated work, named financial-analyst. The instruction reads:

```
Use the financial-analyst subagent to analyze the budget impact of: $ARGUMENTS
```

The command file also names no particular decision. `$ARGUMENTS` is a placeholder that stands for the decision to be analyzed, so the same prompt can be applied to different decisions.